**Alternatives to adaptive thinking, by model**

Whether a model thinks is one of the latency levers in the Claude Cookbook's latency optimization notebook, and the alternative it tests depends on the model. Claude Haiku 5.5 is run with thinking turned off, using the type `"disabled"`. Claude Sonnet 5.5 is run with the type `"between_tools"`. Both depart from the baseline type, `"adaptive"`. All three values travel in the same Claude API request parameter, `thinking`, shown here as Python SDK keyword arguments:

```python
{"model": "claude-haiku-5-5", "thinking": {"type": "disabled"}}
{"model": "claude-sonnet-5-5", "thinking": {"type": "between_tools"}}
```